**Can I send just `@Claude !fork` to open the new thread and decide what to ask later?**

No. In Claude Tag (Claude in Slack), the prompt after `!fork` is required. It is what kicks off the new thread, and Claude begins working on it there right away, so write it as the request you want handled first:

```text
@Claude !fork compare the two options we narrowed down to
```

To continue in another channel, put the channel mention before the prompt, as in `@Claude !fork #channel <prompt>`. The new conversation has the original thread as background, which means the prompt doesn't need to repeat it. Run the command inside a public-channel thread that Claude is part of.